Aisha placed a sign-in gateway in front of the relay that her team's Claude Code sessions use. The gateway adds `X-Forwarded-User` to each request, along with several headers that begin with `X-Gateway-`, and she is drafting a script to delete them.

No script is needed. Claude Code's self-hosted Agent Proxy removes additional request headers before it forwards a request when they are listed in `SELF_HOSTED_AGENT_PROXY_STRIP_HEADERS`. The variable has no default and takes comma-separated header names. A name that ends in `*` is a prefix, so one entry covers her gateway's whole family of headers:

```bash
export SELF_HOSTED_AGENT_PROXY_STRIP_HEADERS='X-Forwarded-User,X-Gateway-*'
```

Whenever a sign-in proxy or load balancer in front of the Agent Proxy adds headers that identify a user, those headers should go in this list. Aisha restarts the proxy afterward, since it reads the variable at startup.